`sesrsc_` is the prefix of a session resource ID in Claude Managed Agents (beta), as in `sesrsc_01ABC...`. A session resource is something attached to a session, such as an uploaded file. In the Anthropic Go SDK, `client.Beta.Sessions.Resources.Add` returns the new resource with this ID, which is separate from the file's ID and is the value needed for detaching.

```go
resource, err := client.Beta.Sessions.Resources.Add(ctx, session.ID, anthropic.BetaSessionResourceAddParams{
    BetaManagedAgentsFileResourceParams: anthropic.BetaManagedAgentsFileResourceParams{
        FileID: file.ID,
    },
})
if err != nil {
    panic(err)
}
fmt.Println(resource.ID) // "sesrsc_01ABC..."
```